AI Fluency for Scientists (beta), on Claude Academy, demonstrates the effect of vague feedback in lesson 15. The learner sends Claude this prompt:

```
Show me the five experiments in my experiments file. Then tell me how you would improve these experiments.
```

The course predicts that the recommended improvements will probably be fine but generic. It explains that they are statistically the most likely improvements, which does not make them the best.